**Q: I added web search to my Claude API request with no special header and it was fine. Can I assume the advisor tool works the same way?**

No. The advisor tool is a server tool like web search, meaning that it runs on Anthropic's infrastructure and not in your application, but it differs on headers. Web search needs no beta header, while the advisor tool requires `advisor-tool-2026-03-01`.

Two identifiers are involved, and they're formatted differently. The tool's `type` in the `tools` array is `advisor_20260301`, with an underscore and a compact date. The beta header value is `advisor-tool-2026-03-01`, with hyphens:

```
anthropic-beta: advisor-tool-2026-03-01
```

Your request needs both the `type` entry and that header.